**Writing the deploy config. Federation rule audience is blank. Which token goes in which env var's file?**

Plan on two JWTs. With a blank audience, the federation rule expects `https://api.anthropic.com`, which usually differs from your app's **Expected audience** on its **Client authentication** tab, so ask your identity provider for one JWT per audience. Then place them like this:

- The federation JWT goes in the file that `ANTHROPIC_IDENTITY_TOKEN_FILE` names. The Anthropic SDK and CLI read it from there.
- The client assertion, which your back end sends to `auth.claude.com`, goes in the file that `CLIENT_ASSERTION_FILE` names.

In Python, the code exchange can load the second one this way:

```python
import os
from pathlib import Path

assertion_file = Path(os.environ["CLIENT_ASSERTION_FILE"])
client_assertion = assertion_file.read_text().strip()
```

This setup is for Linked billing, a Claude Platform OAuth beta feature.